One agent loop that loads skills and tools on demand never chooses a subagent, so there is no route to mark right or wrong. That makes "did the right subagent get picked" unusable for comparing a routed design with a single-loop design. Anthropic's single-agent-loop-kit handles this in its Baseline step: a routing-accuracy eval stays untouched while a router still exists, and it is excluded from the comparison between designs.